Before recommending a command-preview add-on to her backend team, Siobhan wants to know what was actually tried for real and what was only checked on paper.

The README of the Blast Radius mod for Claude Code separates the two. In live Claude Code tests, run before the fixes from its pre-release review, `rm -rf build` was held for more than 30 seconds; Cancel kept the files and Proceed deleted them. `git reset --hard` listed the two changed files and Cancel kept them, and `git clean -fdx` was held. Force pushes and migrations were not run at all, only checked against the command classifier.

The review fixes are covered by tests of the classifier, the measuring step and the hold queue, run with Node against a stand-in for Claude Code. According to the README, they haven't been re-run in a live session.